Fixing a confusing eval report from the claude-api skill's full viewer takes two steps: edit `_state.json` or the runner's `grade` output, then run the report builder again. A typical case is a terse metric id that makes sense to the eval's author and to nobody else reading the panel over the Eval table. The remedy for such an id is to give it a `label`.